`getLiveTranscriptionClient()` is the method of the Zoom Video SDK for Web client that returns the transcription client, the object on which transcription methods are called. It is called after joining the session. The returned object's `startLiveTranscription()` method is awaited to begin transcription. The transcription guide in the partner-built Zoom plugin for Claude wraps that call in try/catch so that a failure to start is caught and logged.

```javascript
const transcriptionClient = client.getLiveTranscriptionClient();

try {
  await transcriptionClient.startLiveTranscription();
  console.log('Live transcription started');
} catch (error) {
  console.error('Failed to start transcription:', error);
}
```